A 5xx response to a create request says nothing certain about whether the Claude API made the resource, and neither does a timeout or dropped connection after sending. For some create methods, the Anthropic Go SDK therefore hands such errors back untouched and resends only after a 429 or a failed connection attempt. The calling code has to check whether the resource exists before trying again. A response marked `x-should-retry: true` does not loosen this rule for those methods, which include `client.Beta.Agents.New()`.